**Context for the URL in the Open external link modal**

Claude's **Open external link** modal shows the destination URL of an MCP App's `ui/open-link` request and asks the user to confirm. The app's own UI should provide enough context that the user can recognize that URL when it appears. This matters for directory connectors with an allowlist too, since the modal still shows for them in some cases.